An online furniture shop has an agent that drafts product descriptions, one batch per run. The developer wants each batch limited to $1.25 and wants his logs to show the limit that each run actually received.

Claude Managed Agents, currently in beta, covers both needs in one call. Each run is a session, an agent instance inside an environment, and a `budget` passed at creation caps its cost at public list rates. The response carries the cap back, so the log line can read it from the returned session.

In the Python SDK:

```python
session = client.beta.sessions.create(
    agent=agent.id,
    environment_id=environment.id,
    budget={
        "type": "limit",
        "max_list_cost": {"amount": "125", "currency": "USD"},
    },
)
print(session.id, session.budget.max_list_cost.amount)  # sesn_01... 125
```

The printed `125` is in US cents, the same unit used in the request, and it equals $1.25 USD.